To stop security risks, redundant code and unnecessary complexity from reaching production, Classmethod had Claude Code look for security problems and for violations of the DRY and YAGNI coding principles. When Anthropic published its customer story, the Japanese cloud integrator was rolling this out gradually, in several projects, as a mandatory AI-powered self-review before each pull request. For instant context and feedback, Classmethod used the `/explain-pr` and `/review-pr` commands.